People inside a company may call the same topic by different names. Someone asking about "Kubernetes setup" could be looking for material that says "Kubernetes", "k8s", "cluster" or "container orchestration". Anthropic's enterprise-search plugin uses exactly that case to show Claude how to write several variants of a query whenever the topic might be worded differently. The rule and its Kubernetes example appear in the plugin's search-strategy skill.